`extend/connect-a-real-api.md` is a recipe in anthropics/agent-sdk-workshop, the repository for Anthropic's Agent SDK workshop. It is the starting point for swapping mock JSON for a real API call, so that data comes from an actual API rather than from stand-in JSON. It belongs to the `extend/` directory, whose recipes are meant for people who finish early or keep building after the workshop, and it applies patterns from the guided demo and breakouts.